**`.replay/<server>/` in plugin eval mocks**

`.replay/<server>/` holds adopted recordings of `type: agent` mocks, the MCP mocks whose replies come from the judge model. Once a recording is copied there, later runs of `claude plugin eval` (Claude Code v2.1.269 or later) answer the identical call from it and make no model call. Commit `mocks/.replay/` together with the rest of `mocks/` so that CI runs are repeatable.